`high` effort plus the system prompt line `Think the problem through before you answer.` puts Claude Sonnet 5.5 close to `xhigh` accuracy on reasoning tasks answered through structured outputs with adaptive thinking, and output tokens rise only modestly. `xhigh` remains the most accurate level, even when the line is absent. At `low` and `medium`, adding the line lifts accuracy but leaves it short of what `high` reaches, and the growth in output tokens is larger.